**We have a test organization in our Claude for Government tenant that skews my numbers. Do I have to delete its rows from the export by hand?**

You don't need to edit the files. On the **Analytics** page (beta) in the Claude for Government tenant admin portal, find the **Organizations** list and clear the checkbox next to the test organization. That leaves it out of both the figures on the page and the CSV files that you download.

After clearing the checkbox, click **Apply** to load your chosen settings. Do this before you click **Download CSV**, because the files cover the days and organizations that you loaded.